**Moving from Amazon Bedrock to Microsoft Foundry: do we lose memory?**

*Our agent relies on Claude's memory tool through Bedrock today. We may switch to Foundry or Google Cloud, and I want to know whether it's a lesser or preview feature there.*

The status is the same on each of them. The memory tool, an Anthropic-provided tool for keeping files across conversations, is stable on all seven platforms listed for it:

- Claude API
- Amazon Bedrock
- Amazon Bedrock (bedrock-runtime)
- Claude Platform on AWS
- Microsoft Foundry
- Claude Models on Google Cloud (Anthropic managed)
- Claude Models on Google Cloud (Google managed)

Both of your candidate destinations appear there, including either way of running on Google Cloud. The tool is also client-side, so the memory files sit in storage that your application controls.